**Is the window for restarting `claude remote-control` only four hours?**

*I stopped my Claude Code server on Friday and figured the sessions would be gone by Monday.*

For the plain command, the window is usually longer. Run `claude remote-control` in the same directory within 30 days of stopping the server and it serves your sessions again. If your `cleanupPeriodDays` setting is shorter than 30 days, that shorter period is the limit.

The four-hour figure can still apply if the first time you ran the server in that directory was before Claude Code v2.1.323. In that case the limit may be about four hours.

After the restart, some sessions may appear offline. Open each one and send a message to reconnect it.